A small logistics company has inherited a route-planning tool written in Go from a contractor who has moved on. Tomás, the only developer on staff, needs to find his way around unfamiliar code, see problems as he works, and tidy up parts of it. He uses Claude Code and is looking for a single addition that covers those jobs.

The Go LSP (gopls) plugin for Claude Code addresses all of them. It brings in gopls, the official Go language server, and provides four things for Go projects: intelligent code navigation, real-time diagnostics, code completion and automated refactoring. Navigation matches his need to move around the code, and real-time diagnostics match his wish to see problems while working. Automated refactoring covers the cleanup, and code completion is there for whatever new code he writes.